**Which thinking feature has budget rules?**

When a colleague asks what rules apply to a budget for Claude's thinking, the Claude Platform feature to look at is the one whose rules include both budgets and model-by-model support. That feature is extended thinking. The answer to the colleague has two parts. Budget rules govern how the feature is used on the Claude API, and the model being called has to be one for which support is specified, a point that is settled separately for each Claude model.